A farm-management app has prompt caching in place and a list of agent jobs that run unattended: a regression run over saved test questions, a pass that tags last season's field notes, and a weekly crop digest. One further job runs as a Claude Managed Agents session. The developer wants the next saving that leaves quality alone.

For unattended agent work such as evaluation runs, backfills and scheduled jobs, the Batch API is the second-largest free cost lever after prompt caching. It halves the price of every token, cached ones included, with results arriving within 24 hours.

Batching combines with most other cost levers, with three exceptions: fast mode, message threads and Claude Managed Agents sessions. The first three jobs can move to the Batch API provided they use none of these. The Managed Agents session cannot be batched.